Capital letters make a rule louder but say nothing about its purpose. Compare two prompts that ban the same punctuation. The first is less effective, and the second is more effective:

```text
NEVER use ellipses
```

```text
Your response will be read aloud by a text-to-speech engine, so never use ellipses since the text-to-speech engine will not know how to pronounce them.
```

The second reveals the goal, and current Claude models (including Claude 4.6 and later models and Claude Haiku 4.5) can generalize from an explanation and respond in a more targeted way. The technique is providing the context or motivation behind an instruction.